**Organization-wide counting of Plugins API limits**

Plugins API rate limits belong to the Claude Enterprise organization rather than to an individual API key. Requests from all of the organization's keys are added together against the same allowances: 300 reads and 60 writes per minute, plus 10 marketplace validations per minute. Creating extra keys therefore adds no throughput. The counters are kept apart from the organization's other Admin API limits.